**I enabled partial messages in the Claude Agent SDK. How do I find the actual words among all these events?**

*My loop now gets a flood of objects, and I can't tell which ones hold the text.*

Filter in three nested steps. First, check each message's type to separate stream events from everything else: a `StreamEvent` instance in Python, or `message.type === "stream_event"` in TypeScript. Second, take the `event` field from that message and look at its `type`. Third, keep only `content_block_delta` events whose `delta.type` equals `text_delta`, because those carry the text chunks. All of this depends on `include_partial_messages` (Python) or `includePartialMessages` (TypeScript) being true, since without it the SDK yields no stream events.